**Repeating the setup for a second tool server**

Last quarter, a sports league's operator enabled per-agent OAuth tokens for a scheduling MCP server. Now referees' agents need a results MCP server too, and she wonders whether the earlier work carries over. On self-hosted Claude Managed Agents, the operator sets up workload authorization grants (beta) once for each MCP server, so she runs the sequence again, in order:

1. Have the owners of the authorization server and the MCP server set up their servers to accept grants.
2. Check that the standard steps fit her server.
3. Allow the hosts and list the authorization server in the settings file.
4. Check all host entries.
5. Restart the servers.

Before step 3, both owners must confirm that no port needed for grants has a service that trusts requests from her network. If either can't, she stops.